**Q: I'm new to mods. I just launched Claude Code with Token Weather and the line above the prompt says 0%. Did I miss a setup step?**

A 0% reading at launch is expected. Before the first response in a Claude Code session, the Token Weather band reads 0%, because no response has reported usage yet.

Token Weather, from the anthropics/claude-code-playground repository, gets its figures by calling `$.session.usage()` and reading `context`. The `tokens` value there is the input tokens that the last response was answered over, and `percent` is `tokens` over `window`. The mod takes a first reading on `session.start` so that the band shows before the first turn, then takes another after each main-loop turn. It needs no environment variables or configuration.